**Poller vs. tool runner for self-hosted Managed Agents: when is each one the right call?**

Ask which half of the job your own code already does. In the Managed Agents beta, the work poller polls the queue and gives you each claimed session, so it fits when you decide how a session is handled, such as launching a sandbox instead of running tools in process. The tool runner fits when the work is already claimed and you only need the tools run; it takes the session ID and a tool list and serves that single session.

| SDK | Poller | Tool runner |
| --- | --- | --- |
| Python | `work.poller()` | `client.beta.sessions.events.tool_runner()` |
| TypeScript | `new WorkPoller()` | `client.beta.sessions.events.toolRunner()` |
| Go | `environments.NewWorkPoller()` | `client.Beta.Sessions.Events.NewToolRunner()` |

If neither situation applies, `EnvironmentWorker` covers both halves.